**The four parts of a Claude Cowork project**

A Claude Cowork project, a workspace tied to one stream of work, contains four things. The user can set up three of them: instructions, which are scoped to the project; scheduled tasks, which are recurring runs belonging to the project; and context, which is the folders or links Claude should work from. The fourth, memory, is built by Claude from the conversations held inside the project.